**Showing tool input live without building it yourself**

Displaying a tool call's input while Claude writes it does not oblige your code to concatenate the pieces. With fine-grained tool streaming (`eager_input_streaming` set to `true`), an application can print every fragment immediately and keep no buffer of its own. In the Anthropic Python SDK, that means printing `event.partial_json` for events whose `event.type` is `"input_json"`, then calling `stream.get_final_message()` and reading `block.input` on the `tool_use` block. Reaction and assembly are separate concerns, and assembly can be left to the SDK's accumulator helper where one is provided.